During a design review at a bike-sharing company, someone asks what would happen if another machine pretended to be the agents' database. The team is preparing to upgrade self-hosted Claude Managed Agents from 0.18.0 to 0.20.0, and the answer depends on its connection strings: an impostor host can collect the database password.

Every connection string that uses a password should contain one of two settings:

- `sslmode=verify-full`
- `require_auth=scram-sha-256`

The second option works only if the database and any connection pooler in front of it support SCRAM authentication. A team that can't confirm this for both should use the first.

On Docker Compose, the stack's own connection string needs no change. The check belongs before the maintenance window, with edits made in the new release's files.